# How to roll out the Claude add-ins for Microsoft 365

These steps are for admins and security teams who are setting up Claude in Excel, PowerPoint, Word and Outlook. They follow what Anthropic described on December 16, 2026.

1. **Install from the Microsoft 365 admin center.** Two listings are involved. One covers Excel, PowerPoint and Word together, and the other covers Outlook alone.

2. **Check how your organization runs Claude.** If it goes through Amazon Bedrock, Google Cloud Vertex AI, Microsoft Foundry or your own gateway, the add-ins can be managed from the Enterprise Admin Console. Anthropic marked this option as beta.

3. **Pick a way to see add-in activity (Enterprise plans).** The security team can review add-in sessions through the Compliance API. It can also choose to stream activity to an OpenTelemetry collector that your organization runs.

4. **Decide on encryption keys (Enterprise plans).** The security team has the option to encrypt add-in data with customer-managed keys.

5. **Set label limits if you use Microsoft Purview (Enterprise plans).** Organizations that use Microsoft Purview can choose which of their sensitivity labels are off limits.

Steps 3 to 5 are controls that Anthropic lists for Claude Enterprise plans, and step 5 applies only where Microsoft Purview is in use. Anthropic directs organizations that want help planning a rollout to its sales team.